A 14% gain in meeting summary accuracy is the headline result in Anthropic's case study on Zoom. Zoom measured it through internal testing. The gain followed the addition of Claude to Zoom's "federated approach," in which Claude works alongside other third-party models, and it applies to summaries generated by Zoom AI Companion, the company's AI assistant.